"Which turn did we lose it on?" is the question nobody can answer about a gardening-advice bot on Claude Haiku 5.5. The team has one captured conversation and only a guess that replayed reasoning is being discarded.

This is preserved thinking at work: the Claude API rejects or drops a `thinking` block once the conversation before it has been edited. The Python 3 script `drop_block_probe.py`, from the preserved-thinking migration workflow, replays a captured conversation with the preserved-thinking controls turned on. It records what the API dropped and why, both per turn and per conversation. Its live modes need credentials, which it does not print.

Before trusting a clean result, the team runs the script with `--self-test`. That option is a three-request proof that the check is running, and it exits non-zero when the check is not.